**FAQ: setting up deferred loading across a growing tool catalog**

These answers cover the Claude API's tool search tool on supported models such as `claude-sonnet-5-5`. Deferring a tool with `defer_loading: true` means that it enters Claude's context only after a search finds it.

*Most of my tools come from MCP servers. Where does the flag go?*
With the MCP connector, `defer_loading` isn't written on individual tool definitions. It belongs on the `mcp_toolset` entry. Put it in `default_config` once to cover the whole server, or in `configs` to decide tool by tool.

*Can I defer everything to save the most context?*
No. A request in which every tool is deferred, the search tool included, fails with HTTP 400:

```json
{
  "type": "error",
  "error": {
    "type": "invalid_request_error",
    "message": "At least one tool must have defer_loading=false. All tools cannot be deferred."
  }
}
```

Take the flag off the search tool, which should never carry it:

```json
{
  "type": "tool_search_tool_regex_20251119",
  "name": "tool_search_tool_regex"
}
```

*Do I lose my tool use examples when I defer a tool?*
You keep them. At the moment Claude discovers a deferred tool, the API expands its `input_examples` along with its definition.

*Does Claude have to guess a tool's exact name to find it?*
It doesn't. With the regex variant, Claude on `claude-sonnet-5-5` and the other supported models searches with broad patterns like `".*weather.*"` and not with exact matches. You can make a tool easier to discover by putting common keywords in its description.

*Is the feature available on Amazon Bedrock?*
Yes. On `bedrock-runtime`, it works through the InvokeModel API and not the Converse API.